Running Claude Mythos 5 with adaptive thinking (Claude picking its reasoning depth for each request) is possible on one of the two Bedrock listings. Amazon Bedrock includes it in the Messages API, while Amazon Bedrock (bedrock-runtime) doesn't list it. The rest of the Amazon Bedrock list is Claude Mythos 5.1; Claude Haiku 5.5; Claude Sonnet 5 and 5.5; Claude Opus 4.7, 4.8, 5 and 5.5; and Claude Fable 5 and 5.1.